**Q: I'm planning to use a PostToolUse hook in Claude Code as a guard that stops bad commands and wipes their output. That covers me, doesn't it?**

It doesn't, because of timing. By the time a `PostToolUse` hook fires, the tool has already run. Any files written, commands executed or network requests sent have taken effect. Replacing the output with `updatedToolOutput` changes what is sent to Claude, but OpenTelemetry tool spans can capture the original output before your hook runs, so the replacement may not be the only copy.

To prevent or modify a tool call before it runs, use a `PreToolUse` hook instead. Keep `PostToolUse` for giving Claude feedback about a result or for replacing the result that Claude reads.